Amara's team tells a Managed Agents session on the Claude API what to deliver, such as a market summary, and later sees grading results labelled with an ID they never chose. She has been matching results to requests by timing.

The link is already in the session's events. When a client sends a `user.define_outcome` input event, the session records an echo of the same type, which the beta List Events endpoint returns:

```
GET /v1/sessions/{session_id}/events?types[]=user.define_outcome
```

The echo's `description`, which states what the agent should produce, is copied from her input. Its `outcome_id` is generated by the server and is an `outc_` ID. Subsequent `span.outcome_evaluation_*` events refer to that ID, and so does the session's `outcome_evaluations` list. Amara stores each `outcome_id` beside its `description`, then joins every grading event to its request by ID.